**How does Orange say its Claude-based manga translations differ from ordinary machine translation?**

Orange, the manga startup featured in an Anthropic case study, says the difference lies in naturalness and character voice. Its claim is that its Claude-powered agent model, the translation agent it built for core translation tasks, produces text that reads naturally and authentically conveys each character's tone and personality. By contrast, Orange says traditional machine translation and LLM-based translation (translation by large language models) struggle with what it calls "mechanical accuracy." This is Orange's own assessment of its system, and it matches the company's aim of preserving the dialogue and voices that make manga distinctive.